`~~compensation data` is the placeholder that the `/comp-analysis` skill in Anthropic's HR plugin uses for a connected compensation data tool. If that connector is connected, the skill has Claude do two things. It pulls verified market benchmarks by role, level and location, and it compares the user's pay bands against real-time market data.